Spend is not always what limits an application built on the Claude API. Sometimes the bill is acceptable and the time users wait for a response is what has to improve. The claude-api skill's `cost-optimize` workflow targets spend, and several of its levers add latency, batch processing above all. For a response-time constraint, the skill provides a sibling workflow named `latency-optimize`.